Auto mode in Claude Code drops broad allow rules that grant arbitrary code execution as soon as you enter it. The dropped rules include blanket `Bash(*)` or `PowerShell(*)`, wildcarded interpreters like `Bash(python*)`, a wrapper followed only by a wildcard like `Bash(timeout *)`, shell rules that start with a wildcard like `Bash(* --version)`, some wildcarded paths like `Bash($HOME/bin/*)`, package-manager run commands, and `Agent` and `Monitor` allow rules. Narrow rules like `Bash(npm test)` stay in effect. Claude Code restores the dropped rules when you leave auto mode.